Getting a pending advisor call to run takes no new input from your side when a Claude API turn has paused. Put the paused assistant message, `server_tool_use` block intact, at the end of `messages`, and resend with the beta advisor tool and its beta header as before. No extra user message or `tool_result` block is required. The new response carries on the executor model's turn after the API performs the consultation. A turn may stop more than once, so apply this procedure each time such a response ends with `stop_reason: "pause_turn"`.